**`inferenceModels` and `allowedWorkspaceFolders` changes without a restart**

`inferenceModels` can be changed by a bootstrap server, the organization's per-user configuration endpoint, with no restart in Claude Desktop 20.12914.0 or later. In those versions, setting `artifactsDesignEnabled` or `artifactsSlidesEnabled` to `false` needs none either. For `allowedWorkspaceFolders`, the restart-free edits are adding a folder without `isDefaultSelected` and without the `mode` `ro`, making a folder writable, and removing the key. If the response also changes a setting that needs a restart, the changed model list and the folder changes wait for that restart.